**Q: My Claude Code hook has the matcher `Edit.*`, and it fired on `NotebookEdit`. That name doesn't start with "Edit". Is this a bug?**

That's the expected behavior. The `.` and `*` characters put the matcher on the regular-expression path, where Claude Code tests it with JavaScript's `RegExp.prototype.test`. That call succeeds on a match anywhere in the value, so `Edit.*` matches both `Edit` and `NotebookEdit`.

When you need a whole-string match, wrap the pattern in `^` and `$`, as in `^Edit$`. A leading anchor alone selects a prefix: `^Notebook` matches any tool whose name starts with `Notebook`. Regular expressions also suit MCP tools, which are named `mcp__<server>__<tool>`. The matcher `mcp__memory__.*` matches every tool from the `memory` server.